Someone has opened an issue on an open-source API gateway that proxies Claude calls. The project's route list carries a short eligibility label beside each route, and the label is blank for requests that choose where the model runs. The issue asks what belongs in the HIPAA column.

That route option is data residency on Claude Platform, and its HIPAA status is Eligible: the feature is eligible for HIPAA readiness. The applicable endpoint is `/v1/messages`, the Messages API, called with the `inference_geo` parameter. The maintainer therefore attaches the label to `POST /v1/messages` requests whose body includes a field like this one:

```json
"inference_geo": "us"
```

The parameter accepts `"us"` for US-only inference or `"global"`, the default. The label should also say that data residency is available on select models. Older models, from before Claude 4.6, return a 400 error when a request includes the parameter.